A workplace tools administrator supports one department on Microsoft apps and another on Google apps. She wants to split Claude sessions by app, and her first filter labels everything starting with "office" as Microsoft.

That filter misfiles sessions. In the Claude Compliance API, the `product_surface` of a local session uses the `office_agents` prefix for both families. Claude for Microsoft 365 reports `office_agents/excel`, `office_agents/powerpoint`, `office_agents/word` or `office_agents/outlook`. The Claude add-ins for Google Docs, Google Sheets and Google Slides report `office_agents/google_docs`, `office_agents/google_sheets` or `office_agents/google_slides`.

She should match on the full value. A bare `office_agents`, with nothing after it, means that the session ran in Claude for Microsoft 365 or one of the Google add-ins but the app was not identified. It cannot be assigned to either vendor, so it belongs in a separate "app unknown" row.